# Three keys, one plugin listing: which organization gets read?

Suppose a parent organization has two linked organizations, Acme Engineering (`91012d09-e48b-438e-a489-1bebfd8fa6f9`) and a second one called Acme Research. Three Compliance Access Keys, each with `read:compliance_org_data`, call a read endpoint of the Admin API's Plugins API while the Compliance API is on. A single call always reads exactly one organization. Which one depends on the key.

**Key A covers the parent and was created in Acme Research.** With no query parameter, it reads Acme Research, the linked organization where it was created. To see Acme Engineering's plugins it adds:

```text
?organization_id=91012d09-e48b-438e-a489-1bebfd8fa6f9
```

The parameter takes a linked organization's UUID, as shown, or that organization's `org_`-prefixed ID.

**Key B is restricted to Acme Engineering.** It reads Acme Engineering and nothing else.

**Key C has no organization of its own.** No default exists for it to fall back on, so it must send `organization_id` on every call.

These rules hold for all the Plugins API reads open to a Compliance Access Key:

- Plugins: list them, or retrieve one.
- Versions: list a plugin's versions, retrieve one, or download a version's files.
- Installation settings and shares: list either for a plugin.
- Marketplaces: list plugin marketplaces, or retrieve one.

The one-organization rule multiplies traffic. If Key A lists marketplaces for both linked organizations, that is a separate call for each. Those calls are charged to the Admin API's rate limits. The Compliance API's rate limits aren't the ones being consumed, even though the credential is a compliance key.